**Q: I found two different setup guides for Claude on Google Cloud. Is one of them just out of date?**

Both can be current, because Google Cloud offers Claude as two distinct services and each has a setup of its own.

- **Anthropic managed:** in Claude Models on Google Cloud (Anthropic managed), Anthropic operates the Claude API, while Google Cloud handles access through your Google credentials.
- **Google managed:** Google operates the Claude models as part of Google Cloud's Agent Platform.

Work out which service you have before you follow any steps. In Python code, the SDK client is a quick clue: `AnthropicGoogleCloud` belongs to Anthropic managed, and `AnthropicVertex` belongs to Google managed. Then use the guide written for that service.